Two teammates install the same add-on for Claude Code and compare screens. On Jonas's large monitor its content sits to the side of the conversation. On Aiko's laptop the same content appears in a frame just over the place where she types. Aiko suspects that her copy is broken.

Both are seeing the normal behavior of a pane, the area that a Claude Code mod opens for its interface. In a wide fullscreen terminal, a pane is a sidebar beside the transcript. In any other case, it is a framed region above the prompt. The mod's JavaScript call is the same for both layouts:

```javascript
await $.ui.open({ id: 'gallery', focus: true, closeOnEscape: true })
```

Jonas gets the sidebar because his terminal is both wide and fullscreen. Aiko's terminal does not meet that condition, so she gets the framed region.